AI Fluency for Scientists (beta), a Claude Academy course, contains 40 lessons and is listed at 3 hours in total. Finishing it does not earn a completion badge. Those 40 lessons are spread across six sections that cover groundwork, context and goals, working habits, agentic work, Claude's evolving capabilities and personal benchmarks.